Knitting patterns for a full sweater run long, and a pattern generator's replies occasionally stop partway through a sleeve. Its developer used to send the unfinished text back as Claude's own turn so the model would carry on from the last row.

Claude Haiku 5.5 rejects that with a 400 error, because a final assistant turn in `messages` is a prefill. The continuation belongs in the user message:

```json
{
  "role": "user",
  "content": "Your previous response was interrupted and ended with `[previous_response]`. Continue from where you left off."
}
```

The app fills `[previous_response]` with the interrupted text, and this turn ends the Messages API `messages` array. The same developer also prefilled small reminders, such as the yarn weight and needle size. On Claude Haiku 5.5, context reminders of that kind go in the user turn as well.